`DELETE /v1/skills/{skill_id}` no longer refuses when versions exist, once the request omits the `skills-2025-10-02` beta header. A single call to this Claude API endpoint deletes the Agent Skill and all of its versions. After migrating, the same is true for SDK deletes through `client.skills` and through `client.beta.skills`. Under the beta the call returned a 400 error while any version remained, so code that treated the refusal as a safeguard needs a check of its own.